The Twilio plugin is listed on the Claude marketplace at claude.com/marketplace/plugins/twilio, where it carries the description "Find the right Twilio API for SMS, voice AI agents, email and OTP." OTP here refers to one-time passcodes used to verify users. According to the listing, the plugin lets people build SMS, voice, email and AI agent features with Twilio's docs and API specs, and it works inside both Claude and Claude Code.